**Where should a draft live if I want Cowork to keep revising it, in a local folder or in the cloud?**

Put it in your working folder. In Claude Cowork, the working folder is the folder on your computer that you add to a task in the desktop app, and it is where Claude edits your files directly. That makes it the place where documents get built and revised. Files reached through cloud connectors behave differently, because each connector allows different things: some are read-and-search only, and others can act on files in specific ways. If your plan involves several rounds of edits on a proposal, keep the proposal in the working folder and start the task from the desktop app.